The compiler at a beekeeping cooperative keeps rejecting one line. A volunteer maintaining the hive records app assumed that fetching a stored PDF from the Claude API would hand back a class with neat properties, the way sending a message does, and typed the variable accordingly.

The Anthropic C# SDK treats this kind of content differently. Some API responses shouldn't necessarily be parsed, such as non-JSON data, so the SDK defines binary-response methods for them. Their return type is `HttpResponse`. `client.Files.Download` belongs to this group, which makes it the right call for the PDF.

```csharp
using System;
using Anthropic;
using Anthropic.Models.Files;

AnthropicClient client = new();

FileDownloadParams parameters = new() { FileID = "file_id" };

var response = await client.Files.Download(parameters);

Console.WriteLine(response);
```

Here `response` is the `HttpResponse`. Its content can be read as a stream with `await response.ReadAsStream()` when the app needs to save the PDF.